**Seeing your own plugins and skills in cost and token metrics**

For Claude Code running on Bedrock, Vertex AI, Foundry or a gateway that you sign in to, OpenTelemetry cost and token metrics started naming your own plugins and skills on January 5, 2027, in version 2.1.359. To keep those names out of the metrics, set the variable `OTEL_LOG_TOOL_DETAILS` to zero:

```
OTEL_LOG_TOOL_DETAILS=0
```